# Where Anthropic-issued keys stop in the Compliance API

Much of the Compliance API is reached with a key, and the prefix of a key tells its reach. A Compliance Access Key starts with `sk-ant-api01-` and works with every endpoint except parts of the Safety Cases API. A Console Admin API key starts with `sk-ant-admin01-`; besides the Admin API, it reaches the Activity Feed and Safety Cases. A Claude API key starts with `sk-ant-api03-`, calls Claude models, and has no use in the Compliance API.

The prefix does not settle everything. Timing matters for Safety Cases: a Console Admin API key works there only when it was created while the Safety Cases API was available. One operation, reading a flagged message, accepts no key of any type and calls for an access token.

Two organization types create neither a Compliance Access Key nor an Admin API key, and use their cloud provider's credentials.

A Claude Platform on AWS organization reads the Activity Feed with AWS credentials, and the calling principal must hold the `ListComplianceActivities` IAM action. AWS credentials can also turn the Compliance API on through a call to Update Compliance Settings. That call depends on a separate action, `UpdateComplianceSettings`, granted on `Resource: "*"`.

A Claude Models on Google Cloud (Anthropic managed) organization authenticates with Google Cloud credentials. The request address for the Activity Feed is built from the base URL without the workspace, with `/v1/compliance/activities` appended to it.